Reviewing costs for a board-game rules assistant, a developer sees that one retry after a refusal received no discount, though the player did get an answer. Logs show two 400 errors just before it.

This is the expected end of recovery for fallback credit, a beta Claude Platform feature enabled with the header `fallback-credit-2026-07-01`. A retry on another model is billed at cache read prices when it sends the refusal's credit token. The two rejected attempts were the continuation of the partial response and the original request, both carrying that token. The third and last step resends the original request without it. Doing so forfeits the credit, and the request goes through at the normal price.

In the Python SDK, `fallback_credit_token=token or anthropic.omit` leaves the parameter out when `token` is `None`. Skip this step if server tools ran in the refused response.